**Is the sandbox lost when an agent hits its spend ceiling?**

No. In Claude Managed Agents (beta), a session that has spent up to the ceiling set at its creation keeps both its sandbox and its history, because it pauses instead of ending. It is treated like every other idle session. To tell this pause apart from other reasons for idling, read the session's `stop_reason`, which holds the value `budget_reached`. The ceiling itself is called the session budget.